Taking a workspace off a federation rule in the Claude API calls for the rule's ID, the workspace's ID and an OAuth access token scoped to `org:admin`. An Admin API key is not an accepted credential for this request. Both IDs are placed in the path of a **DELETE** request, which is the operation known as Remove Federation Rule Workspace:

```
DELETE /v1/organizations/federation_rules/{federation_rule_id}/workspaces/{workspace_id}
```